**Want to put `managedMcpServers` in the `desktop` block of a Claude apps gateway policy. Minimum version? Any format gotchas?**

You need Claude Code v2.1.232 or later on the gateway server. The `desktop` block is where a policy sets Claude Desktop's own settings, and the same v2.1.232 minimum applies to two other keys you might put there: `disabledBuiltinTools` and `coworkEgressAllowedHosts`.

The format point concerns the value's shape. Claude Desktop's `managedMcpServers` takes an array, not an object, so write it as a list. It is Claude Desktop's own setting, separate from the `managedMcpServers` key in a policy's `cli` block, which provides MCP servers to Claude Code clients and requires v2.1.259 or later on both the gateway server and clients.